**A warehouse scanner app that cannot display prose**

Priya maintains a handheld scanner app for a warehouse. Every message sent to Claude has to end in one of several actions, but she does not want to hard-code which action, because the right one depends on what the worker typed.

The Claude API covers this with the `tool_choice` parameter, which controls how Claude calls the tools passed in `tools`. The value `any` means that Claude must call one of the provided tools and is free to pick which. In the Anthropic Python SDK:

```python
response = client.messages.create(
    model="claude-haiku-5-5",
    max_tokens=4096,
    tools=tools,
    tool_choice={"type": "any"},
    messages=messages,
)
```

The model matters. Claude Haiku 5.5 (`claude-haiku-5-5`) accepts forced `tool_choice`, which covers both `{"type": "any"}` and `{"type": "tool"}`. Claude Opus 5.5, Claude Sonnet 5.5, and Claude Fable 5.1 reject it with a 400 error.